`jwt_issuer` is the SPIRE Server setting that supplies the `iss` claim on JWT-SVIDs, the signed tokens that carry a workload's SPIFFE identity. Anthropic's Workload Identity Federation requires both `iss` and `iat` before a workload can reach the Claude API, although the JWT-SVID spec mandates neither. SPIRE fills in `iat` automatically, so `iss` is the one you configure. This excerpt of the server configuration is not a complete file:

```text
server {
    trust_domain = "prod.example.com"
    jwt_issuer   = "https://oidc-discovery.prod.example.com"
    # ...
}
```

Other SPIFFE implementations must also be configured to populate both claims.